# Troubleshooting: Claude followed my formatting rule in one chat but not in the next

**Symptom.** In one Claude chat you wrote "From now on, any answer you give me should be in the form of a table," and the answer that followed was a table. You then started a new chat with memory turned off, asked the same question, and did not get a table.

**Cause.** You typed the rule into one conversation. Claude should follow it inside that chat, but a new chat started with memory off likely will not apply it, despite the words "from now on".

**First step: ask Claude.** Claude Academy's course "AI Fluency for Scientists (beta)" teaches that the best opening move when troubleshooting with an AI is simply to describe the problem and ask for help solving it. In the chat that gave the wrong format, send:

```
In a different chat, I asked you to answer all my questions in the form of a table, but you did not do that here. What would I have to do for you to answer all my questions as tables in the future? Give me a step-by-step guide.
```

Claude will probably tell you to go to Settings and add the rule as a standing instruction, meaning an instruction saved in Settings instead of typed into a single conversation.

**Fix.** Follow those steps and save the rule in Settings. Should any step confuse you, ask Claude again.

**Check.** Start one more new chat with memory turned off and repeat your question. The reply should now arrive as a table, since a standing instruction is meant to reach future chats even when memory is off for them.